A Claude API request with `speed: "fast"` may fail with a `429` error while the organization has not yet reached its fast mode rate limit. One explanation is a recent steep rise in fast mode traffic, since a sudden increase in usage can trigger that error without the rate limit being exceeded. The constraint responsible is fast mode's own set of ramp limits.